**Tracking new versions of an org-owned desktop extension**

Once an organization owns a desktop extension, uploading a newer version of it is logged in the Claude Compliance API under its own activity type, distinct from `desktop_extension_uploaded`. The entry identifies the extension through `extension_id`, states the uploaded `version`, and can include an `attestations` array. To list these version uploads, filter the feed on `desktop_extension_version_uploaded`:

```
GET /v1/compliance/activities?activity_types[]=desktop_extension_version_uploaded
```